For months, a podcast network's internal dashboard pulled Claude activity without trouble. It stops one morning with no deploy and no configuration change. The Claude Compliance API returns 401 with type `authentication_error`:

```text
API key has expired.
```

This message means that a Console Admin API key (`sk-ant-admin01-...`) has passed its expiration date. The fix is to create a new key, switch the dashboard to it, and resend the request.

The message also shows which kind of key is involved. Compliance Access Keys (`sk-ant-api01-...`) are not created with an expiration date, so a developer juggling several credentials should look at the Console Admin API key. One detail matters for the replacement: to call the Activity Feed, `GET /v1/compliance/activities`, a Console Admin API key must be created while the Compliance API is enabled for the organization.